**Walk me through what happens in Vega when a detection fires. Where do humans come in?**

Vega's platform runs a loop of detection skills, which are engineers' expertise encoded on Anthropic's Agent Skills format, and there are three kinds. Triage skills decide whether the alert escalates to an incident and attach their reasoning. Investigation skills then analyze the incident before any human looks at it: they form a hypothesis, gather evidence, and draft an explainable conclusion with recommended next actions. Optimization skills write approved verdicts back into the detection so that it fires sharper next time. Humans keep control through approval, since engineers sign off on every change.